**Fixing the Windows EBADF transcript read error in Claude Code**

The EBADF error that Claude Code reports on Windows when a resumed session's transcript can't be read is addressed by excluding the transcript folder from software that scans or intercepts file reads, such as security, encryption or endpoint-management tools. Transcripts live here by default:

```text
%USERPROFILE%\.claude\projects
```

If `CLAUDE_CONFIG_DIR` is set, they are under the directory it names. Where an exclusion can't be added, put Claude Code on that software's list of allowed applications. Then resume the session again.